**In the Zoom Video SDK for Windows there's a single `onSessionLeave()` with no arguments, so the app never receives a leave reason. Is that correct?**

No. `IZoomVideoSDKDelegate`, the SDK's C++ callback interface, declares `onSessionLeave` twice: one overload takes no arguments and the other takes `ZoomVideoSDKSessionLeaveReason eReason`. The Windows API reference in the partner-built Zoom plugin (Anthropic's knowledge-work-plugins repository) lists both among the session callbacks, next to `onSessionJoin()` and `onError`, which carries an error code and an integer detail code. Two password callbacks, `onSessionNeedPassword` and `onSessionPasswordWrong`, complete the group, and each receives an `IZoomVideoSDKPasswordHandler* handler`.

```cpp
virtual void onSessionJoin() = 0;
virtual void onSessionLeave() = 0;
virtual void onSessionLeave(ZoomVideoSDKSessionLeaveReason eReason) = 0;
virtual void onError(ZoomVideoSDKErrors errorCode, int detailErrorCode) = 0;
virtual void onSessionNeedPassword(IZoomVideoSDKPasswordHandler* handler) = 0;
virtual void onSessionPasswordWrong(IZoomVideoSDKPasswordHandler* handler) = 0;
```